Claude Opus 4.5 can use interleaved thinking, which is reasoning between tool calls, as a Messages API beta on Claude Models on Google Cloud (Google managed) and on Microsoft Foundry (hosted on Anthropic). It works only when the deprecated extended thinking and the beta, `interleaved-thinking-2025-05-14`, are both in place. Microsoft Foundry (hosted on Azure) has no entry for Claude Opus 4.5 under this feature.